The + > Design system menu in Claude's message box is where you see and choose which design system a Claude Slides deck uses. A design system set up in Claude lets it build the deck in your brand's fonts and colors. If a deck doesn't look like your brand, check which design system is selected in that menu.